Kwame inherited a fleet of Claude Desktop machines with a forgotten device profile that contains a single old plugin setting, `organizationPluginsUrl`. His company also configures devices through the Enterprise Admin Console. Before approving an update, he wants to know what that leftover profile will do.

Claude Desktop v4.16336.0 (2026-11-03) began to ignore a setting past its deprecation date, such as `organizationPluginsUrl`, instead of treating it as a configuration error. A device profile that holds only such settings has no effect from that release. Previously, it locked local settings and set aside a served configuration.

The consequence for Kwame involves deletion. If the Enterprise Admin Console delivers the device's configuration, that configuration applies again, and its retention periods then delete idle sessions for good. He should review those periods in the console before the update reaches these machines.